A product designer who edits stylesheets now and then opens Claude's panel in VS Code for the first time and faces several login buttons. Her company pays for a Team plan, she has never handled an API key, and she doesn't want to pick an option that bills per use.

The right choice on the sign-in screen of the Claude Code extension for VS Code is **Claude.ai subscription**. That button covers the Pro, Max, Ultra, Team, and Enterprise plans, so her Team plan qualifies. She clicks it in the chat panel and then finishes signing in from her browser. The **Anthropic Console** button on the same screen is meant for people who use a Claude Console account and pay for API usage.